Kenji is a student building a Zoom meeting monitor for a C++ course. He cares only about who goes on mute, so he plans to write a single callback and skip the rest.

That plan falls short in the Zoom Windows Meeting SDK. An audio listener subclasses `IMeetingAudioCtrlEvent`, the SDK's audio event interface, and it must implement all of that interface's pure virtual methods. The Zoom plugin's architecture guide declares its example this way:

```cpp
class AudioEventListener : public IMeetingAudioCtrlEvent {
public:
    void onUserAudioStatusChange(IList<IUserAudioStatus*>* lstAudioStatusChange) override;
    void onUserActiveAudioChange(IList<unsigned int>* plstActiveAudioUser) override;
    void onHostRequestStartAudio(IRequestStartAudioHandler* handler) override;
    void onMuteOnEntryStatusChange(bool bEnabled) override;
    // ... implement all other required methods
};
```

These four overrides are not the full set. The guide marks other required methods as still to be implemented, and Kenji can find them by reading `meeting_audio_interface.h`.